# Mac versus Linux: reaching the containerized OpenShell gateway

The openshell-policy quickstart in Anthropic's claude-quickstarts repository can run the NVIDIA OpenShell gateway as a Docker container. The preparation is shared: `make pki` produces the gateway's CA, server and client certificates and JWT key, and `make gateway-up` starts the gateway on 127.0.0.1:18670 and registers it for the OpenShell CLI. The platforms differ in what can reach that address.

| | Mac with Docker Desktop | Linux |
|---|---|---|
| Gateway's network | Docker Desktop's host network, which belongs to its Linux VM; 127.0.0.1:18670 is the VM's loopback | Shared with the host |
| Reachable from the machine itself | No | Yes |
| Ops container | Needed for the OpenShell CLI, prover, `ant` and agentpolicy | Optional |
| OpenShell software on the host | None | The CLI and prover, if the ops container is skipped |
| Running most `make` targets | Prefixed with `scripts/ops` | As they are, when the host has those tools |

On Docker Desktop the gateway is placed on the VM's network, where OpenShell's per-sandbox supervisors dial it, and it requires mutual TLS (mTLS).

A Linux user who skips the ops container sets one variable so that the CLI and agentpolicy, the quickstart's policy tooling, find the gateway that `make gateway-up` registered:

```sh
XDG_CONFIG_HOME=$PWD/state/openshell/config
```

A machine that already runs an OpenShell gateway can keep it. The containerized gateway has its own ports, its own compose project and its own sandbox label, so the two can run side by side on one Docker engine.